**Glossary: terms in a Claude API stream (TypeScript SDK)**

**Stream.** The value returned by `client.messages.stream({ model, max_tokens, messages })`. Code reads it with `for await (const event of stream)`, one event per pass.

**`content_block_start`.** The event that opens a block of content. Its `event.content_block.type` identifies the block, for example `"thinking"` or `"text"`, and this is the natural moment to print a heading before the content follows.

**`content_block_delta`.** The event that carries a piece of content. `event.delta.type` names the variety, and each variety stores its content in its own field.

**`text_delta`.** A piece of the answer, read from `event.delta.text`.

**`thinking_delta`.** Thinking content, read from `event.delta.thinking`.

**Thinking summary.** The thinking text requested with `thinking: { type: "adaptive", display: "summarized" }`. Claude Opus 5.6 and Claude Sonnet 5.6 send a summary only when the thinking block it belongs to finishes.

**`input_json_delta`.** The form in which a tool's input is streamed. If the tool lacks `eager_input_streaming`, each parameter is held back by the API and the input comes all at once at the end.

**`eager_input_streaming`.** A tool setting that, when `true`, streams tool input as it is generated. Tools used in streaming requests should set it.

Several of these terms appear together in one loop:

```typescript
for await (const event of stream) {
  if (event.type === "content_block_start") {
    console.log(`\n-- ${event.content_block.type} --`);
  } else if (event.type === "content_block_delta") {
    if (event.delta.type === "thinking_delta") process.stdout.write(event.delta.thinking);
    if (event.delta.type === "text_delta") process.stdout.write(event.delta.text);
  }
}
```